The output template of the proposal-builder skill, in Anthropic's Small Business plugin, includes the rule "Always show the comparables." Comparables are the past jobs used to arrive at a price, and the owner's review lists them with dates and amounts on a "Based on" line. The template's reason is that showing them is the difference between a price the owner can approve in ten seconds and one the owner rebuilds from scratch.